`/team-onboarding` is a Claude Code command that can offer team sharing. On Team and Enterprise plans, Claude Code 2.1.333 (November 30, 2026) narrowed that offer so that it appears only when the session is running on the user's claude.ai login. In a session that is not on that login, the command does not offer team sharing.